`created_at` and `updated_at` are the two timestamps on the `anthropic_beta_memory` resource of the Anthropic Terraform provider. Both are read-only and use RFC 3339 format. The first records when the memory was created, and the second when it was last changed. The author of that change is found elsewhere, in `created_by` on the memory version that `memory_version_id` references.